# Code review: a spend limit response for Claude Desktop

A team runs its own LLM gateway and wants Claude Desktop to show a user who has spent $271.40 of a $500.00 monthly limit. The draft body for its HTTP `200` answer to `GET /api/oauth/usage` has the right overall shape, a `limits` list and an `extra_usage` object, but the details need work:

```json
{
  "limits": [
    {"kind": "spend", "group": "monthly", "percent": 54,
     "resets_at": "2027-02-01T00:00:00Z", "is_active": true}
  ],
  "extra_usage": {
    "is_enabled": true,
    "monthly_limit": 500,
    "used_credits": 271.40,
    "currency": "usd"
  }
}
```

**Blocking: `utilization` is absent.** The draft relies on `percent`, which is the share used on a scale of 0 to 100. For a `spend` limit, however, Claude Desktop reads the share from `utilization` in `extra_usage`. All five `extra_usage` fields are also mandatory, and users don't see the spend limit when one is missing or malformed.

**Blocking: `currency` is lowercase.** The value must be a three-letter code in capitals.

**Blocking: the amounts use the wrong scale.** `monthly_limit` and `used_credits` are the amounts multiplied by 100, so $500.00 is written `50000` and $271.40 is written `27140`. The same scale applies to a daily or weekly spend limit, despite the field's name.

**Fine as written:** `is_enabled` is `true`, which is the value it must have.

The corrected body:

```json
{
  "limits": [
    {"kind": "spend", "group": "monthly", "percent": 54,
     "resets_at": "2027-02-01T00:00:00Z", "is_active": true}
  ],
  "extra_usage": {
    "is_enabled": true,
    "monthly_limit": 50000,
    "used_credits": 27140,
    "utilization": 54,
    "currency": "USD"
  }
}
```

If this user also had a 5-hour or weekly limit, `limits` would gain a `session` or `weekly_all` entry with its own `percent` and `resets_at`.